When a user might take more than 5 minutes to reply, a cached Claude conversation prefix on the default lifetime may not last until the next request. Developers willing to pay an additional cost can keep the entry longer by setting this in the request:

```json
"cache_control": {"type": "ephemeral", "ttl": "1h"}
```

That setting selects the 1-hour cache duration, which every platform supporting Claude's prompt caching offers.